# Reference card: the `clear_at` field on Claude API system messages

**Purpose.** A `role: "system"` message placed in the middle of a Claude API conversation becomes turn-scoped when it carries `"clear_at": "next_user_message"`. This is the form for a reminder that should govern one turn. It suits models with preserved thinking, where each `thinking` block is checked against the conversation that came before it: Claude Fable 5.2 and 5.1, Claude Mythos 5.2 and 5.1, Opus 5.5+, Sonnet 5.5+ and Claude Haiku 5.5.

**Availability.** The field is in beta and requires `mid-conversation-system-clear-at-2026-08-21`.

**Shape.**

```json
{"role": "system", "clear_at": "next_user_message", "content": "Quote prices in euros in this reply."}
```

The message is appended directly after the `tool_result` message that it applies to.

**Rules.**

| Topic | Rule |
|---|---|
| Content | Only `text` content is allowed. |
| Caching | The message takes no `cache_control` marker, so the cache breakpoint goes on the user turn before it. |
| Legal positions | Like any mid-conversation system message, it must follow a user message, or an assistant message that ends in a server-tool result. |
| Wrong position | The request returns a 400. That error concerns placement and is not a thinking-binding failure. |
| What clears it | The next user message does, including one made up solely of `tool_result` blocks. |

**Lifetime in a tool loop.** No human input is needed to end the reminder. If the model answers with another tool call and the application returns the result, that result message is the "next user message", and the reminder is cleared at that point.

**Model exception.** On Sonnet 5.5, do not send a per-turn reminder after every tool result. The warning covers this turn-scoped message and any other way of delivering the reminder.